**Briefing: the July 23, 2026 update to Claude's voice mode**

On July 23, 2026, Anthropic announced an update to voice mode, the feature that lets people use Claude by speaking. The changelog entry was titled "Voice mode now runs on Claude Opus and Claude Sonnet and reaches your tools," and it was labeled as a beta.

*What changed.* The update had three parts. Voice mode began running on Claude Opus and Claude Sonnet as well as Claude Haiku. It gained access to the tools that a user has connected to Claude. It also began speaking many more languages.

*Languages.* Anthropic named nine of the added languages: French, German, Hindi, Indonesian, Italian, Japanese, Korean, Portuguese and Spanish. The announcement introduced these with the word "including," so the nine are examples from the larger set of new languages.

*Starting model.* With three models supported, voice mode needs a rule for which one to open with. It starts on the last model that the user worked with in text chat. Someone whose most recent typed conversation was with Claude Sonnet therefore begins a voice conversation on Claude Sonnet.

*Availability.* The beta went to all chat users on three platforms: mobile, desktop and web. The plan decides how much of it a user gets. Claude Opus, Claude Sonnet and the use of every connected tool come with paid plans.